Specialists that you made in the closed Claude Science desktop app come over to Claude as plugins. The transfer happens when you use claude.ai/move-claude-science to add your app work to Claude. There is one exception: Specialists do not come over this way if your organization has HIPAA compliance enabled.